**What an approved address can do**

Information from your task can travel to a website inside a link's address, and a site you approve can send Claude on to a different site with no second question. For the first risk, read the whole address before answering. Cowork's web fetch prompt shows it in full when Claude asks to fetch a page in a task on your computer. Some accounts don't get this prompt, and older Claude Desktop versions or tasks in the cloud may work differently.